Kwame is prototyping a pantry inventory tool over a weekend. He has a label photo and an instruction for Claude, and he is unsure whether they need two separate messages.

One message carries both in the Claude Cookbook's vision-with-tools recipe for the Claude API (Python, `claude-opus-5-5`). A user message's `content` can be a list of content blocks, and the recipe puts the image block first and the text block after it.

```python
message_list = [
    {
        "role": "user",
        "content": [
            {
                "type": "image",
                "source": {
                    "type": "base64",
                    "media_type": "image/png",
                    "data": base64_string,
                },
            },
            {
                "type": "text",
                "text": "Please print the nutrition information from this nutrition label image.",
            },
        ],
    }
]
```

In this snippet `base64_string` is the PNG file encoded as base64 text. Kwame passes `message_list` as the `messages` argument of his request.